**Since each Workspace in the Anthropic Console has its own rate limit, I can set one above our organization's limit for a heavy workload, correct?**

No. Workspaces, the unique environments Anthropic added to the Anthropic API Console in September 2024, do let you adjust rate limits for each workspace independently, but those adjustments have to stay within the overall organization rate limits. The organization's limits remain the boundary, and a Workspace setting doesn't take you past them. Anthropic's stated purpose for per-workspace rate limits is to better manage the load across various deployments, for example by tuning a staging Workspace's limit separately from a production Workspace's limit.